An event planner has connected several systems for her agency, but this month she wants Claude to work with only one of them. Next month the project changes, and she would rather not set everything up again.

AnythingMCP, a plugin in the Claude marketplace that turns business APIs into MCP tools Claude can use, puts this choice in the sign-in step. During sign-in, the user chooses exactly which MCP servers Claude may reach. The listing adds that the user can change or revoke that choice at any time, with no reconnect needed. The planner can therefore select the one MCP server she needs when she signs in. When the next project starts, she can change the selection or revoke access, and she does not have to reconnect AnythingMCP to do so.